**The `events` body parameter of Send Events (Amazon Bedrock)**

The `events` array in the beta Send Events request for Managed Agents on Amazon Bedrock (`POST /anthropic/v1/sessions/{session_id}/events`) accepts six kinds of entry:

1. A user message.
2. A user interrupt, which pauses the agent.
3. A tool confirmation, which confirms or denies a tool execution request.
4. A custom tool result.
5. A system message.
6. An MCP elicitation response, which answers an `agent.mcp_elicitation` event.